Using rubric criteria effectively over time depends in part on calibrating the judging. Two adjustments do this: editing the pass condition in a rubric's `What pass requires` field, or tuning the prompts given to the LLM judges. A simple loop of partnering with education researchers or practitioners is the suggested approach, and evaluators may also want separate judges with more detailed per-criterion instructions. The guidance appears in the evals README of the anthropics/k12-teacher-skills repository.